**Just installed the AWS Serverless plugin for Claude. Do I need a special command to switch on its skills, or what do I type?**

No command is needed, because the skills in the AWS Serverless plugin activate automatically based on context. Describe the task in ordinary language. The Claude marketplace listing suggests prompts like these:

- "Create a new Lambda function triggered by an SQS queue"
- "Deploy my serverless app using SAM"
- "Set up an EventBridge rule to route events to my Lambda"
- "Build a durable function workflow with retry and checkpoint logic"
- "Help me debug cold starts in my Lambda function"

They span creating, deploying, event routing, durable workflows and debugging.